Months ago, Victor added his company's plugin catalog to his personal Claude Code settings, pointing at his own fork with background refreshing switched on. IT has since rolled out a policy that registers a catalog with the same name. Victor's fork is no longer used, and he wonders whether his `autoUpdate` choice survived.

It did not. The policy is a managed settings entry under `extraKnownMarketplaces`, the key that registers plugin marketplaces. A managed marketplace entry replaces any lower-precedence entry with the same name, and the fields of the two entries don't merge. Victor's `source` and his `"autoUpdate": true` are both dropped, even if the managed entry never mentions `autoUpdate`.

For administrators, this means that a managed entry should state every field they want, since nothing carries over from a user's same-name entry.